**Claude can now zoom, but the environment cannot**

After an upgrade from `computer_20251124`, Claude is able to request zoomed views even though the integration never opted in. The default flipped: the earlier `enable_zoom` field was `false` unless set, while zoom starts enabled on the Claude API's `computer_toolset_20260801`. There are two ways forward. Implementing the `zoom` member tool needs no extra configuration. If the environment has no such handler, disable the member through `configs`:

```json
{"type": "computer_toolset_20260801", "configs": {"zoom": {"enabled": false}}}
```